**Where do I generate the API key? Our deploy template has a slot for an Anthropic key, and I can't find one for Claude Models on Google Cloud (Anthropic managed).**

You can drop that slot, because this platform has no API keys. The Claude Console can't create keys for the Anthropic organization behind it. Requests are authenticated with a Google access token, which the SDK clients (in beta) get from Application Default Credentials, the set of Google credentials available in your environment. In TypeScript, the constructor takes no secret:

```typescript
import { AnthropicGoogleCloud } from "@anthropic-ai/google-cloud-sdk";

const client = new AnthropicGoogleCloud();
```

Your template needs the project ID and workspace ID instead, for example in `ANTHROPIC_GOOGLE_CLOUD_PROJECT` and `ANTHROPIC_GOOGLE_CLOUD_WORKSPACE_ID`. The Google identity behind the token must hold `roles/claude.user` on the project.